Before closing a ticket, the IT admin at a language-learning app wants evidence that the job is finished. The app serves Claude to learners, and its curriculum writers and engineers use Claude too. She has just put the staff's usage under the same safeguards as customer traffic, and she has started drafting her own list of spot checks.

Anthropic already provides a verification step. The feature is Enterprise Frontier Safeguards (EFS), in beta under the company's agreement with Anthropic. The staff work in the internal organization, meaning the separate organization for a company's own use of Claude, linked to the one that carries customers' traffic. Once EFS is set up in a new workspace there, she confirms the result by following "Check your setup" in the EFS setup guide. That procedure comes last, after creating or linking the internal organization, waiting for any copy of Legacy zero data retention, and setting up EFS.